**Why a workspace ARN does nothing for most telemetry destination permissions**

An administrator on Claude Platform on AWS might try to confine telemetry destination management to one workspace with a resource such as `arn:aws:aws-external-anthropic:{region}:{account-id}:workspace/{workspace-id}`. That ARN is ineffective for creating, reading, listing, updating, deleting or testing destinations, and for listing a destination's workspaces, because those IAM actions operate at the account level. Their statements take `Resource: "*"`. Among the telemetry destination actions, only `AddTelemetryDestinationWorkspace` and `RemoveTelemetryDestinationWorkspace` are not account-scoped.